**A validation check by legal experts before deployment**

Shortly before a Claude API legal summarization system goes to production, teams often hand a small number of generated summaries to legal experts for a quality check. The sample stays small because expert review costs a lot of money and time when applied across many documents. Legal experts may also be the authors of the reference summaries used for comparison. Among the evaluation methods for a summarization prompt, this expert review is known as human evaluation.